The founder of a fitness-class app knows how many minutes members spent on video last month and wants a dollar estimate where heavier usage is charged at different rates. The partner-built Zoom plugin in anthropics/knowledge-work-plugins offers `estimateMonthlyCost(participantMinutes)` in its minutes-calculation guide. Participant-minutes, the Zoom Video SDK billing unit, are the sum of each participant's session duration. Pricing is graduated: each tier bills only the minutes that fall inside it, at its own `pricePerMinute`.

```javascript
for (const tier of PRICING_TIERS) {
  const tierMinutes = Math.min(remaining, tier.upTo - previousLimit);
  if (tierMinutes <= 0) break;
  totalCost += tierMinutes * tier.pricePerMinute;
  remaining -= tierMinutes;
  previousLimit = tier.upTo;
}
```

`remaining` starts at `participantMinutes`, while `totalCost` and `previousLimit` start at 0. The loop stops when no minutes remain. The function returns `estimatedCost` as `Math.round(totalCost * 100) / 100` with `currency: 'USD'`. The guide's tier rates are examples, so current Zoom pricing needs checking.